**Idea: count Claude's thinking titles and match their phrasing to fill in a percentage bar. In my tests the lines all began with "Outlining". Safe to ship?**

Don't build on that pattern. Thinking titles are short status lines from a Messages API beta (header `thinking-display-titles-2026-12-01`, streaming, `thinking.display` set to `"titles"`), and application code should not parse them. Three properties can change: the wording, the number of titles, and the language they are written in. Matching on "Outlining" depends on the wording and the language, and counting titles depends on the number. A thinking block can even have no titles. Show the latest title to the user as plain text. For a continuing sign of progress, add an estimated token count to the same stream.